# `bootstrapUrl` sessions and `customHeadersHelper`

`bootstrapUrl` connects Claude Desktop sessions to a Claude apps gateway, the self-hosted service that sits between clients and the model provider. Sessions connected this way do not send the header produced by `customHeadersHelper`, the Claude Code setting (v2.1.341 or later) that names a script printing a short-lived token header. As a result, a proxy in front of the gateway that insists on that header blocks those Claude Desktop sessions.